Counting seedlings in nursery trays is the job a greenhouse manager wants to hand to Claude on Google Cloud's Vertex AI. She already has one tray photo that her staff counted carefully, and she wonders whether it can help with the others.

It can, through one-shot prompting: showing Claude a single worked example before the real question. With images, this means placing multiple image-text pairs in one message, first the example picture with its known answer, then the target picture with the question. The Claude Academy course on Vertex AI lays it out like this:

```
[Image of 11 marbles]
The image above has 11 marbles in it.

[Image of 12 marbles]
How many marbles are in this image?
```

Providing the example significantly improves Claude's accuracy on the target image; in the course, Claude correctly answered 12. Because the request holds multiple images, each is limited to 2000px in height and width.